In Claude for Manufacturing, `onboarding` is the single home for configuration. Its instructions state: "Every configurable value in this plugin has its home here, and no skill hard-codes one." The skill's output is therefore shared across the plugin, and nine other skills read what it produces rather than carrying their own fixed values.